A post-production house has editors in one city and clients in another. Lena, who coordinates the projects, wants everyone to look at footage together on their Macs, with the person presenting, the person running the session and the people giving feedback each having their own controls. Creative studio review rooms, the fourth of five macOS Video SDK scenarios in the partner-built Zoom plugin for Claude (in the anthropics/knowledge-work-plugins GitHub repository), cover this case. The scenario offers high-quality desktop video previews and remote collaboration. It also has role-based controls, meaning controls that depend on a participant's role, and it names three roles: speakers, producers, and reviewers. Lena can map her presenting editor to speaker, herself to producer and her clients to reviewers when she describes the app to a developer.